`limit` in Claude Platform's Usage and Cost Analytics API (beta) counts rows. Its default is 20 and its maximum is 1,000. Splitting `/v1/organizations/analytics/cost` by `cost_type` or `token_type` adds extra rows, and those are not counted against it. When calling with curl, page by hand: while the response has `has_more` set to true, repeat the request with the same parameters and add the cursor from `next_page`.

```
page=<next_page>
```